**Only one person can manage the family's phones in Tinyphone, right? My mother wants to help with the kids' iPhones.**

That isn't the case. The Tinyphone plugin for Claude includes a skill called `tinyphone-family-members`, which covers the people who manage a family's phones in Tinyphone. Its examples are a second parent, a grandparent or a sitter who is helping, so a grandmother fits one of the listed cases. The skill also covers those people's roles and how to invite someone. The plugin's listing says Claude asks you before it invites someone, so Claude checks with you before an invitation goes out.